A machine learning engineer has to pick one of several language models for a seller-facing chat tool and suspects that technical scores alone won't settle it. Grab's selection process, described in Anthropic's case study, is one example to consider. Grab evaluated multiple AI models by testing both technical capabilities and real-world business impact. The team tracked how each model performed on merchant engagement and retention, and it interviewed merchant partners to understand their experiences. Grab Product Manager Chris Collard reported the outcome: "We ran evaluations focused on our GrabMerchant AI Assistant use case, and Claude models demonstrated the best performance for our requirements." The finding is Collard's, it concerns Grab's own requirements for its merchant advisor, and the case study does not name the Claude model versions tested.